**`claude-chat-history` on macOS**

`claude-chat-history` is the string whose hash names the Claude Office add-in's chat history folder on macOS. Inside the folder for a given origin (the `scheme://host:port` the add-in is served from), chat history is at `IndexedDB/<uppercase SHA-256 of "claude-chat-history">`. The claude-for-msft-365-install plugin's export-data guide gives this command for checking the hash:

```bash
printf 'claude-chat-history' | shasum -a 256
```